A chat started in a personal Claude account after its move, but before it closes, will usually end up in the organization, which can then access it. This window of a few weeks exists for people whose Pro, Max, or Ultra plan came from the Apple App Store. Buying credits once the move is done brings no refund later. At the end of the window the personal account shuts and Anthropic deletes it according to its data retention practices.